**Worked example: a research agent confined to two sites in Claude Managed Agents**

Suppose a team builds an agent in Claude Managed Agents (beta) that answers questions from two known sites, `docs.example.com` and `blog.example.com`. The agent uses only the `web_search` and `web_fetch` tools. The team's first idea is `unrestricted` networking, since the agent works on the web. That mode is unnecessary here, because the sites can be named.

**Step 1: list the sites in the environment.** In a cloud environment with `limited` networking, `allowed_hosts` is the list of reachable hosts, and it applies to `web_search` and `web_fetch` as well. With the Python SDK:

```python
environment = client.beta.environments.create(
    name="research-two-sites",
    config={
        "type": "cloud",
        "networking": {
            "type": "limited",
            "allowed_hosts": ["docs.example.com", "blog.example.com"],
        },
    },
)
```

**Step 2: point the search at them.** The `web_search` tool has its own setting, `allowed_domains`. Putting the same two sites there, on top of `allowed_hosts`, makes the tool search those sites.

**Step 3: account for the side effect.** An entry in `allowed_hosts` is not reserved for the web tools. Both hosts are now open to the sandbox itself too.

**What the team avoids.** Under `unrestricted`, anything inside the sandbox could be sent out, whether files, tool outputs, credentials or secrets. Pages and API responses that the agent reads could also contain prompt injection, meaning embedded instructions that change the agent's next action. An explicit host list is the recommended way to reduce these risks.

**If requirements change.** Should the agent later need sites that nobody can list beforehand, `unrestricted` becomes reasonable. The team would then keep secrets and sensitive files out, pass only task-specific credentials, consider `always_ask` or `auto` as the permission policy for any `bash` tool, and watch session events.